Which task suits AI, which tool should handle it, what data should go in, and what should remain with you? A small business owner is meant to think through those questions before handing anything over. In Claude Academy's AI Fluency for Small Businesses course, answering them is called Delegation. It is the first half of the Delegation-Diligence loop, whose second half, Diligence, is about owning what the AI returns.